**So every request gets answered by somebody now?**

*I set `fallbacks="default"` in my Python streaming app and planned to treat each finished stream as a success.*

Not every one. Server-side fallback (Claude API beta, header `server-side-fallback-2026-07-01`) retries a refused request on another model, but a refusal remains a possible outcome. A stream that finishes is therefore not proof of an answer. Look at the stop reason on the `message_delta` event:

```python
refused = False
for event in stream:
    if event.type == "message_delta":
        refused = event.delta.stop_reason == "refusal"
```

When `refused` is true, no model answered the request. Throw away whatever text streamed, even if part of it was already on screen.